**Q: Is having people review outputs still worth it in a prompt eval?**

It can be, depending on how much time you have. Human graders, people who manually review and score model outputs, provide the most flexibility of the three grader types in Claude Academy's Claude with Amazon Bedrock course, ahead of code graders and model graders. Their drawback is that the work is time-intensive and tedious. The course names five things they are useful for evaluating: general response quality, comprehensiveness, depth, conciseness and relevance. When one of those qualities is what you want to measure and you can accept the slow manual effort, human review is a suitable choice.